**Q: My employer invited me to its Claude Team organization. Do I need to export my personal account's data first to bring my work along?**

No export is needed. When you join a Claude Team or Enterprise organization, you can bring much of your personal account's work straight into the organization's workspace. There are two limits. The move is possible only if your personal account and your organization use the same email address, and not everything moves. The help article "Move your personal Claude account to a Team or Enterprise organization" has the details.